**Q: Got a paste-ready brevity instruction? Multi-turn assistant, real users, Claude Opus 5.**

Here is one written for a user-facing multi-turn product:

```text
Keep responses focused, brief, and concise. Keep disclaimers and caveats short, and spend most of the response on the main answer. When asked to explain something, give a high-level summary unless an in-depth explanation is specifically requested.
```

Its three sentences each do something different. The first sets overall brevity. The second limits caveats so the main answer gets most of the space. The third makes a high-level summary the default for explanations, while users who specifically ask for depth can still get it. An instruction like this is useful because Claude Opus 5's default responses run longer than those of prior Opus models.